**`left_click` as the template for the other clicks**

`left_click` defines the input that `right_click`, `middle_click`, `double_click` and `triple_click` also use in `computer_toolset_20260801`, the computer use toolset on the Claude API. Both parameters are optional: `coordinate` is an `[x, y]` point, and `text` lists modifier keys to hold during the click. Leaving out `coordinate` makes the click happen at the current cursor position, and `scroll` follows that rule as well.

```json
{ "name": "double_click", "toolset_name": "computer", "input": { "coordinate": [500, 300] } }
```